# Onboarding memo: what stays your job when the API holds the conversation

Welcome to the team. Our chat service calls the Claude Messages API with Message Threads, a beta that needs `message-threads-2026-08-12` on every request of a thread. The server keeps the conversation briefly, which keeps requests small, but several responsibilities remain in our code.

**Files.** The thread holds a file by reference. Do not remove anything that a live conversation uses; every such file must stay available.

**History.** We store the full conversation ourselves. It is what we resend in a new create request after a 404 `thread_not_found`. It is also what we count when we need a token figure: threads have no token counting support, so the count comes from the whole conversation plus `system` and `tools`.

**Summaries.** Nothing compacts a thread for us. To shorten a conversation, our code produces the summary and begins a new thread with it as a plain message, including `system` and `tools` in that create request.

**Feature conflicts.** A 400 `thread_unsupported_request` tells us that the request uses something threads can't take. Look at `error.details.unsupported`, which identifies the feature when the field is there. Then remove the feature, or send that request with no `thread` field.

You may also be asked about ZDR. Message threads are not ZDR eligible. That status applies to threads only: using them does not affect how an organization uses other features that are ZDR eligible.